Before writing any code, a backend engineer at an architecture firm sketches a database table to mirror the roles in the firm's Claude Enterprise organization. She needs to know which columns to create and how to type the dates.

The Claude API's List RBAC Roles endpoint (`GET /v1/organizations/rbac_roles`, Claude Enterprise organizations only) returns RBACRole objects, each with six fields:

- `type`: always `"rbac_role"`
- `id`: the role's ID
- `created_at`: when the role was created
- `display_name`: the role's name
- `source`: whether the role is built-in or custom
- `updated_at`: when the role was last updated

Both `created_at` and `updated_at` are RFC 3339 datetime strings, such as `"2024-10-30T23:58:27.427722Z"`, so she parses them into timestamp columns. Because Anthropic may change a built-in role's `display_name`, she uses `id` as the table's key.